A key minted when a developer signs in to Claude Code with a Claude Console account belongs to that developer alone, and it ceases to function once the developer is removed from the workspace or organization. Such keys live in a place that also isolates Claude Code's usage and rate limits from the organization's other Claude API workloads. Anthropic creates that place automatically upon the first such sign-in by any member of the Claude Platform organization. It is called the Claude Code workspace.